Ayumi's web app for a film production team shows an agent's saved documents as a tree. The top level renders well, and now she needs a click on a folder to reveal what is inside it.

List Memories, the beta Claude API endpoint for listing memories (text documents) in a memory store, supports that click directly. With `depth=1`, deeper memories are grouped into `memory_prefix` items, which are directory markers. A marker's `path` includes a trailing `/`, as in `/projects/foo/`. Ayumi passes that value as `path_prefix` on the next list call:

```bash
curl "https://api.anthropic.com/v1/memory_stores/$MEMORY_STORE_ID/memories?path_prefix=/projects/foo/&depth=1" \
    -H 'anthropic-version: 2026-10-21' \
    -H 'anthropic-beta: agent-memory-2026-07-22' \
    -H "Authorization: Bearer $ANTHROPIC_API_KEY"
```

No string editing is needed, since a prefix must end with `/` anyway. The prefix appears in request URLs, so it must not contain secrets or personally identifiable information.